**Q: My slide body is fine but the headline is bland. Can Claude fix only the headline?**

It can. Claude for PowerPoint edits individual objects, and a slide title is one of them. Select the title and state what you want. Given the generic title "Regulatory Landscape" and the instruction "Make this title more specific to the story we're telling," Claude changed it to "Regulation as a Growth Catalyst" and left the body content the same. This precision is useful when you are polishing a deck for a specific audience, because you avoid regenerating an entire slide to fix one headline or tighten one paragraph. You work object by object, as you would manually, but faster.